**Session retrieval as the fallback check**

Retrieving a session is how you spot a model fallback in self-hosted Claude Managed Agents. A fallback happens on the `anthropic` provider when a safety classifier declines a request and another Claude model answers instead. Compare the model ID on the retrieved session with the agent's own model: if a fallback model produced the latest reply, its ID appears in place of the agent's. The check concerns the most recent reply, and watching events won't help, because none reports a fallback.